**Underscore or colon? I keep seeing "workspace developer" spelled two ways.** Is one of them a typo in our Anthropic Terraform code?

Both spellings are correct, and they belong to different arguments. The underscore form is a workspace role, which gives a service account the developer role in a workspace:

```hcl
resource "anthropic_workspace_service_account" "ci" {
  workspace_id       = anthropic_workspace.research.id
  service_account_id = anthropic_service_account.ci.id
  workspace_role     = "workspace_developer"
}
```

The colon form is a scope, set on the `anthropic_federation_rule` that lets a workload act as that account:

```hcl
oauth_scope = "workspace:developer"
```

In the Anthropic provider's team setup for the Claude API, both appear side by side. The membership resource ties the account to the workspace through `workspace_id` and `service_account_id`, and the rule's scope limits what the tokens issued through that rule can do.